**When a flagged message comes back without content**

Sometimes Get Review Item (`GET /v1/compliance/review/items/{item_id}`, beta, in the Claude API's Compliance API) returns a message whose `details.content` is null. Either no copy was ever stored, reported as `not_captured`, or a stored copy exists and can't be returned, reported as `stored_copy_unavailable`. More types may be added later. The details also carry `message_id` and `model`, the latter being the model the call named, or null if it wasn't recorded. The explanation for the missing content is in `content_unavailable_reason`.